# Decision guide: does your Claude for Government tenant need SCIM?

SCIM is the standard protocol that identity providers use to push users and groups to a connected service automatically. In Claude for Government it keeps accounts created, updated, and deactivated in step with the agency's directory. Connecting it is optional.

| What you want | SCIM needed? |
|---|---|
| Accounts for people when they first sign in | No |
| Model access and usage limits set for a person | No |
| Accounts deactivated in step with the directory | Yes |
| Provisioning rules | Yes |
| Group mappings | Yes |
| Group-specific settings | Yes |

Provisioning rules, group mappings, and group-specific settings depend on SCIM because they act on the directory groups that the identity provider pushes. Model access and usage limits come from each person's seat tier, and an organization owner can assign a seat tier on the Users page with no SCIM connection.

**Does SCIM close off first-sign-in accounts?** It doesn't. A person whom the directory has never sent still gets an account at first sign-in if a sign-in rule, a routing rule that runs at each sign-in, covers them.

**Can it be added later?** Connecting SCIM keeps existing accounts, and none has to be deleted first. A directory entry links to the account with the same email address when a provisioning rule names that person's organization, or at the latest at their next sign-in once they are in an organization. A directory deactivation reaches an account only after that link exists.

**What does setup require?** A tenant administrator configures SCIM entirely from the Identity and access page, with no action from Anthropic. The tenant needs at least one verified domain before a SCIM token can be generated.